To act on events from just one Zoom meeting, an app filters incoming events by meeting ID inside its handler code. Filtering is needed because most of Zoom's event systems work at account level, so a single subscription delivers events for every meeting in the account. The Zoom plugin for Claude covers this among the common pitfalls in its event-subscription guide, where the belief that one can subscribe to events for a specific meeting is labelled a misconception.